**Can the Claude API fail loudly when it would otherwise shrink my image?**

*Our pipeline pre-resizes everything so that coordinates match. My worry is someone adding a new scanner feed or changing models, and clicks drifting without anyone noticing.*

Both changes can cause that. A new image source may produce different sizes, and a model on another resolution tier has different limits, so server-side resizing can return silently. Add the optional `transformations` field to the image content block in your Messages request:

```json
{
  "type": "image",
  "source": { "type": "base64", "media_type": "image/png", "data": "..." },
  "transformations": { "oversized_image": "error" }
}
```

With `oversized_image` set to `"error"`, a request that would have resized this image is rejected, and the mismatch shows up as an error.